Hiro runs the hosting for a site with a Zoom diagnostics page, and an update goes live next week. His worry is that returning visitors will keep getting stored copies of the old script and WebAssembly files after the new ones are published.

Two items address this in the safe upgrade checklist for the Zoom Probe SDK, kept in the partner-built Zoom plugin in Anthropic's knowledge-work-plugins repository. The first is to add a cache-busting strategy for JS/WASM updates, that is, a way of making caches fetch the new JavaScript and WebAssembly files. The checklist names two options: asset fingerprinting or versioned URLs. The second is to confirm CDN (content delivery network) and browser cache invalidation behavior before production rollout. Hiro picks one of the two strategies, then checks how the CDN and browsers drop old copies ahead of launch.